Asked to review a weather dashboard's code, an agent reports on installers and PDFs instead. Its developer had saved Anthropic's orchestration mode example for the Claude API in his downloads folder and launched it from there.

The Python example runs bash commands in the directory it was started from:

```python
WORK_DIR = os.getcwd()
```

Pointing it at the dashboard therefore means starting it inside the dashboard's project folder. The one exception is the `DOC_TEST_MODE` environment variable, meant for Anthropic's automated docs harness. When it is set, bash gets a small throwaway fixture directory that is removed on exit, so it should stay unset for real runs.

The working directory only sets where commands run. There is no sandbox, and every command has the permissions of the process that launched the example.